**Quality guidelines and process steps in Claude prompts**

Quality guidelines and process steps are the two main approaches to being specific in a prompt for Claude. Quality guidelines list the qualities that the output should have. Process steps lay out specific steps for the model to follow before it gives its final response. The two are not alternatives that exclude each other, and professional applications often use them together.